Margins of 0.5 and 1.1 percentage points, with intervals reaching below zero (2.3 fewer to 3.2 more, and 1.2 fewer to 3.3 more), show no advantage and no disadvantage. Those were the pass-rate margins of Claude Opus 5.5 with Claude Haiku 5.5 subagents, with and without a delegation prompt, in Anthropic's October 2026 coding benchmark on Claude Managed Agents. The yardstick at the same cost was computed, not tested: a straight line representing some tasks sent to Claude Opus 5.5 at `low` effort and the rest at `medium`.